`skill-creator`, a skill in the anthropics/claude-plugins-official repository, tells Claude to watch context cues when choosing its words, because the people using it vary widely in familiarity with coding jargon. By default, "evaluation" and "benchmark" count as borderline but OK. "JSON" and "assertion" are treated more strictly: Claude should see serious cues that the user knows these terms before using them without explanation. When Claude is in doubt, a brief explanation or short definition of a term is fine.